**Why the billing channel can block a Claude promotion**

How a person pays for Claude can decide whether a promotion is usable. Besides the general rule that coupons and promotions are for first-time paid plan users, there is a restriction on subscribers who pay through a mobile store instead of holding a direct subscription. For now, promotions are out of reach for these App Store subscribers, and that holds on iOS and on Android alike.